**A stargazing newsletter with a short list for searching and one ban for reading**

An amateur astronomy newsletter has an agent draft its weekly sky guide. The editor wants searches drawn from two observatory sites only, and wants page loads open everywhere except one ad server.

Claude Managed Agents (beta header `managed-agents-2026-04-01`) supports this, because the `web_search` and `web_fetch` tools each carry their own domain list. A config entry picks one list type: `allowed_domains` names the only hosts the tool can reach, and `blocked_domains` names hosts it cannot reach. In the Python SDK:

```python
tools=[{
    "type": "agent_toolset_20260401",
    "configs": [
        {"name": "web_search",
         "allowed_domains": ["sky.example.com", "example.org"]},
        {"name": "web_fetch",
         "blocked_domains": ["ads.example.com"]},
    ],
}]
```

Different list types on different entries are fine. Both types on one entry are not: the API answers with a 400 `invalid_request_error` that includes `Only one of allowed_domains or blocked_domains may be set.`